A skill in Claude Code is a way to save a prompt that works so that anyone on your team can run it as a `/command`. It makes a prompt repeatable once it has worked for your project. You can ask Claude Code to turn a recurring task into a skill with a request like this one, which names the command `/precommit`:

```text
create a /precommit skill for this project that runs the linter and tests, then drafts a commit message
```